Mei Lin, a cloud engineer at an insurer, expects to change the Claude Office add-in's settings several times before they are right. Waiting a day or more after each attempt would stretch the work over weeks.

The debug command of Anthropic's claude-for-msft-365-install plugin recommends sideloading for this kind of iteration. Sideloading means pointing Office directly at a local manifest, the XML file that defines the add-in. It skips Admin Center deployment, so the 24–72 hour cache wait doesn't apply.

Sideloading is per-user and per-machine, and it does not touch tenant deployment. What Mei Lin sideloads affects only her own account on her own computer, and her colleagues' centrally deployed add-in is unaffected. It is meant purely for debugging and iterating on one's own machine.